**Why a member can't find a model in Claude Enterprise**

A member reports that a model isn't listed in their model picker. In a Claude Enterprise organization there are two explanations. The member's custom roles may all lack a grant for the model, or the model may be switched off at the organization level. An organization-level disable removes the model for Owners and Admins too, not just for custom role members. That setting is found under Organization settings > Models.